**Why re-applying under the same tag does not upgrade Claude Gateway**

An operator who re-applies the Claude Gateway Terraform module for Cloud Run without changing the tag will find the earlier gateway version still deployed. The `image` attribute that Terraform sees is the same as before, so no new revision is made. Without a new revision the tag is never looked up again, because the only moment at which Cloud Run turns a tag into a digest is revision creation.